Leadership's first request when reviewing forecast scenarios is an audit trail. A narrative memo covers the why behind the differences between cases, and a separate record covers the what: which inputs moved and by what amount. Claude produces that record when the prompt tells it, for every scenario, to "list the assumptions you changed and by how much."